Alongside its concepts, examples and references, the `zoom-meeting-sdk-electron` skill in the partner-built Zoom plugin of Anthropic's knowledge-work-plugins repository comes with `RUNBOOK.md`, described as a "5-minute preflight and debugging checklist." It also has three troubleshooting documents for the Zoom Meeting SDK on Electron: Common Issues (`troubleshooting/common-issues.md`), Version Drift (`troubleshooting/version-drift.md`), and Deprecated and Contradictions (`troubleshooting/deprecated-and-contradictions.md`).